A developer at a podcast-hosting service is writing raw HTTP requests to set up an agent that tidies transcript files on the company's own servers. She has listed the request bodies she needs and is now checking whether the feature must be switched on in some way.

It must. Self-hosted sandboxes in Claude Managed Agents, which run an agent's tool calls on infrastructure you control, are in beta and require one beta header value:

```text
managed-agents-2026-04-01
```

Beta headers give access to experimental features and new model capabilities before they become part of the standard API. She should include `managed-agents-2026-04-01`, spelled exactly with its date, as the beta header on her Managed Agents requests. Because self-hosted sandboxes are in beta on every model, picking a different Claude model for the agent does not take the feature out of beta.